For a .NET console tool that should type out Claude's words while tools run automatically, the job is to filter events down to text. First test each event with `TryPickContentBlockDelta`, next test its `Delta` with `TryPickText`, and write `textDelta.Text` when both succeed. The events arrive grouped by API call, one inner stream each, from `runner.Streaming()` on the C# SDK's tool runner (beta).

```csharp
// runner was created with client.Beta.Messages.ToolRunner(...)
await foreach (var stream in runner.Streaming())
{
    await foreach (var streamEvent in stream)
    {
        if (streamEvent.TryPickContentBlockDelta(out var deltaEvent)
            && deltaEvent.Delta.TryPickText(out var textDelta))
            Console.Write(textDelta.Text);
    }
}
```